**Meaning of the `retries_exhausted` stop reason**

`retries_exhausted` on a `session.status_idle` event says that a Claude Managed Agents (beta) agent gave up on an error. Where dynamic workflow runs are involved, its timing is ambiguous. The agent may have quit before reading the notice that the server sends when a run ends, or after reading it, and nothing in the idle event distinguishes the two. A client therefore never counts this idle as completed work.